**Worked example: capping a contract review at $250**

A team uses Claude Managed Agents (beta) to review several hundred contracts. Their agent has dynamic workflows on, so it can start a workflow run that reads the contracts in parallel. Every agent in a run uses tokens, and the team wants total spend held to $250.

**Setting the cap.** A session budget limits what the session spends, and workflow runs count toward it. The team sets it in the call that creates the session, because an existing session can't be given a budget afterward. Amounts are in cents, so $250.00 is written as a `max_list_cost.amount` of `"25000"`. Writing `"250"` would have capped the session at $2.50.

**Watching the run.** The team's client reads the primary thread's stream. It can't see the workflow that the agent wrote or the calls that the agent makes to start and manage the run, so it tracks `workflow_run.*` events. After `workflow_run.created` supplies a `workflow_run_id`, `workflow_run.status_running` reports that execution has begun. These events have no webhooks, but listing the session's events returns them, which lets the client read them later.

**Reaching the cap.** Partway through, the session hits $250 and the run pauses. The stream shows `workflow_run.status_idle`, an event that reports a pause without giving the reason.

**Resuming.** The team raises the amount to `"40000"`, which is $400.00. Runs that the budget paused resume when the budget is raised or removed, and `workflow_run.status_running` is sent again. The review finishes with `workflow_run.status_ended` and a `result` of `{"type": "completed"}`.